**Claude Opus 5, PHP: at which effort levels is disabling thinking legal?**

At `high` and below. Claude Opus 5 accepts `thinking: ['type' => 'disabled']` from the Anthropic PHP SDK as long as the effort, the depth setting passed in `outputConfig:`, is `high` or lower. Since `high` is also the default effort on Claude Opus 5, a request that disables thinking and never mentions effort is valid.

The two levels above it, `xhigh` and `max`, cannot be paired with disabled thinking, and that combination returns a 400. For those levels, leave `thinking:` out or send `['type' => 'adaptive']`. This rule is specific to Claude Opus 5: Claude Opus 5.5 and Claude Opus 5.6 reject `disabled` at every effort.